**Which MCP servers survive a `setMcpServers()` call that omits them**

Leaving a server out of a TypeScript Agent SDK `setMcpServers()` call does not always stop it. A plugin-provided server, a server from a settings file, or a stdio, HTTP or SSE server passed through the `mcpServers` option goes on running. Omission does disconnect an in-process SDK server or one that a previous `setMcpServers()` call added, provided the session is not a cloud session. Only those disconnected servers show up in the `removed` array of the returned `McpSetServersResult`.